**Would lowering effort let me disable thinking on Sonnet 5.6?**

*I remember some Claude model accepting `{ type: "disabled" }` provided effort wasn't too high. Hoping the trick applies to my Ruby app.*

You're remembering Claude Opus 5, and the rule doesn't carry over. On Claude Sonnet 5.6, Claude Opus 5.6 and Claude Opus 5.5, thinking is always on. The Claude API answers `{ type: "disabled" }` with a 400 on these three models at every effort level, and a thinking budget gets a 400 too.

Two forms work, and they are equivalent: leave `thinking` out of the `client.messages.create` call, or send it explicitly:

```ruby
thinking: { type: "adaptive" }
```

To influence how deep the thinking goes, set `output_config.effort`.